Amazon Bedrock bearer tokens, which authenticate calls to Claude without AWS request signing, come in a short-term and a long-term type. To aim an IAM Deny statement at the long-term type, add a condition on the token type. Compare the endpoint's key (`bedrock-mantle:bearerTokenType` on `bedrock-mantle`, `bedrock:bearerTokenType` on `bedrock-runtime`) using `StringEquals`, and give `*` as the statement's `Resource`. Do this in both Deny statements. The string that the key has to equal is `LONG_TERM`.